# Worked example: switching Claude Code to fullscreen from a session with launch flags

Maya starts Claude Code with a custom system prompt loaded from a file:

```bash
claude --system-prompt-file ./reviewer-prompt.txt
```

Partway through, she types `/tui fullscreen` to move to fullscreen rendering. The renderer stays the same, and Claude Code answers with `Cannot switch renderers in this session`, giving this reason in parentheses:

```text
launch flags: a custom system prompt, a tool allowlist, or restricted settings
```

**Why it refused.** A renderer switch means a restart of the Claude Code process, and `--system-prompt-file` is a flag that Claude Code doesn't pass back to the restarted process. Flags with the same effect include `--system-prompt`, `--append-system-prompt-file`, a `--tools` allowlist, `--setting-sources` and `--permission-prompt-tool`. Since Claude Code declined to restart, it also saved nothing, so Maya's choice of fullscreen was not recorded.

**What an older version did.** Before v2.1.234, the same command would have gone ahead with the restart, and Maya's relaunched session would have been running without the restrictions she had started with.

**How she gets fullscreen.** Maya opens a session that has none of those flags:

```bash
claude
```

Inside that session she runs:

```text
/tui fullscreen
```

Provided the new session has no other restrictions and no background work running, Claude Code restarts and saves the `tui` setting. The saved setting switches every later session too. To return to the earlier renderer, she runs `/tui default`, again from a session started without the restrictions.